**Q: Since Amass is pitched as unified, I expected a single search tool covering everything. Is that what the connector exposes?**

No. The Amass Connector for Claude provides six search tools, one for each of its six datasets, which Amass calls Cores:

```
search_amass_biomedcore_records
search_amass_drugcore_records
search_amass_genecore_records
search_amass_patentcore_records
search_amass_regulatorycore_records
search_amass_trialcore_records
```

Every name follows the same pattern, with the Core's name in lowercase between `search_amass_` and `_records`. BioMedCore covers publications and conference abstracts, DrugCore drugs and molecules, GeneCore human genes, PatentCore (in Preview) life science patents, RegulatoryCore FDA and EMA approvals, and TrialCore clinical trials. The unification Amass describes is that entities are linked across sources within a single connector.